Claude Code and Claude Science are told apart by a single rule in Anthropic's Claude Science product guide: "Use Claude Code when the output is software that ships to other teams; reach for Claude Science when the output is an analysis, a figure, or a result." Claude Code is Anthropic's command-line interface for software engineering teams, and Claude Science is its application for the digital steps of research. The rule turns on what the work produces.